**Q: I have old code on Text Completions and I'm moving to the Messages API. Does the system prompt still go at the top of the prompt text?**

The two Anthropic APIs handle it differently, according to the evaluation answers in the Claude Cookbook guide "Retrieval augmented generation" (July 2, 2024). With the Text Completions API, the system prompt was part of the prompt text itself, placed before the first `\n\nHuman:` turn. With the Messages API, you supply it through the `system` parameter of the request. When you move your code, take the text that came before the first `\n\nHuman:` marker and pass it as `system`.